**I'm leaving my company next month. The Claude API key I linked to myself belongs to the org, so it keeps running, right?**

It won't. Linking a Developer API key to yourself makes it a personal key, and a personal key stops working when you leave the organization or are removed from it.

The key acts as you and carries your roles. It works either in one workspace or in the workspaces where your role allows API use. Once you are no longer in the organization, anything that still sends that key loses access. If colleagues depend on a workload that uses it, have an organization admin create a service account key for that workload before your last day.